`enabledPlugins` is a map of plugin IDs that can appear in Claude Code managed settings, the settings an organization deploys to developer machines. On Claude Code v2.1.282 or later, an invalid entry is dropped with a warning while the other entries stay enforced. A value that isn't a map of plugin IDs, or one in which every entry is invalid, is dropped whole with a warning.